A contract review that finds nothing wrong calls for a short message to the business stakeholder. Stretching the result to three paragraphs for the appearance of thoroughness is ruled out. Where "this is fine, sign it" is the honest verdict, those words are what Claude is told to deliver. The instruction comes from the note on tone in `stakeholder-summary`, the skill in Anthropic's commercial-legal plugin (claude-for-legal repository) that translates completed reviews for readers outside legal.